# Incident review: a ticket tool that ran when it should not have

**System.** In this illustrative case, a Python SDK worker served custom tools for a Claude Managed Agents session (beta) with async tools, meaning that the agent could continue while calls waited. Inside its stream loop, `agent.custom_tool_use` events whose `evaluated_permission` was `"ask"` went to this branch, where `approved_by_user` and `call_tool` are the team's own functions:

```python
approved = approved_by_user(event.name, event.input)
client.beta.sessions.events.send(session.id, events=[{
    "type": "user.tool_confirmation",
    "tool_use_id": event.id,
    "result": "allow" if approved else "deny",
}])
if approved:
    client.beta.sessions.events.send(session.id, events=[{
        "type": "user.custom_tool_result",
        "custom_tool_use_id": event.id,
        "content": [{"type": "text", "text": call_tool(event.name, event.input)}],
    }])
```

**What went wrong.**

1. Another client denied a call while a reviewer was still deciding. The branch never checks whether the call has closed, so the tool ran anyway. An interrupt would have caused the same fault.
2. The worker restarted, which the simple loop does not handle. Recovery code saw `ask` on a call and requested approval again, although an approved call keeps showing `ask`.
3. Recovery read pending calls only from `stop_reason.event_ids` on the latest `session.status_idle` event. That list names the calls to answer in a paused session, but with async tools it can be incomplete, and one call was missed.

**Fixes.**

- Search the session's events for an existing confirmation before sending another.
- Skip a call whose session thread has terminated, or whose thread already shows an `agent.tool_result` or `user.custom_tool_result` for it that the worker did not send.
- Answer calls as their events arrive, because the `requires_action` idle event may be late or absent.
- Track handled IDs, since several idle events can list one call and each call must run only once.